File IDs in a Bash result from the code execution tool on the Claude API describe what that one command left behind for capture. The capture happens when the command completes, looks only at the top level of a single directory, and reports each file as a `file_id` entry in the result's `content` list. The directory starts fresh and empty for each `bash_code_execution` call, and the command reaches it through the variable `$OUTPUT_DIR`.